The Text Editor tool and the Memory tool on Claude Platform have one design trait in common: both are driven by commands. Beyond that, each has its own particulars. For the Text Editor tool, there is a schema and a reference implementation. For the Memory tool, there is a directory structure, along with implementation patterns that a developer can follow.